Biomni, the biomedical research agent that runs on Claude, is designed with flexible autonomy. The term means that scientists decide how much control they retain over the agent's work. The options range from co-pilot mode to fully automated execution, and the choice depends on the task and on the scientist's preferences, as Anthropic's customer case study describes.